**Threshold-triggered compaction**

Threshold-triggered compaction is one way to run the Claude API's compaction, which replaces earlier turns with a summary so a long conversation stays within the context window. Compaction starts at a set token count. The request that crosses that count writes the summary first and only then answers, so the time spent summarizing is added to that user's turn. The API accepts a threshold no lower than 50K tokens.